`speed` is a key of the `model` object for a Managed Agents (beta) agent, and the value `"fast"` requests fast mode. Support inside Managed Agents depends on both model and platform. Claude Opus 5.5 accepts it on the Claude API and on Claude Models on Google Cloud (Anthropic managed). Claude Opus 5 accepts it on the Claude API only. On Opus 4.7 and Opus 4.8 the setting returns an error. These rules describe Managed Agents; Messages API requests and other platforms are covered separately.

```python
model={"id": "claude-opus-5-5", "speed": "fast"}
```